`discovery` mode, in which Anthropic reads an OIDC discovery document to federate SPIRE workloads with the Claude API, works only when the SPIRE OIDC Discovery Provider is deployed and reachable from the public internet over HTTPS. A default SPIRE install does not include the provider. You add it yourself as a separate service next to SPIRE Server before relying on this Workload Identity Federation mode.